Mei-Ling, a support lead at a software company, is considering having a model grade her help bot's answers. Her doubt is that a long, impressive reply might pass even when it leaves out something essential.

The end-to-end evaluation in the Claude Cookbook guide "Retrieval augmented generation" (published July 2, 2024) offers a recorded case. Its judge, Claude 3.5 Sonnet, compared each generated answer with a reference answer and marked it incorrect when a critical component was missing. One reference named three key metrics: accuracy, cost and speed. The generated answer covered accuracy and speed and added F1 score, consistency, structure and bias/fairness. It mentioned "overall cost" only briefly at the end, not as a main criterion, and the judge returned:

```xml
<is_correct>false</is_correct>
```

To use this approach, Mei-Ling writes reference answers that state every essential component, since those are what the judge checks against.